Session configuration for the Zoom Video SDK UI Toolkit has three required fields: `videoSDKJWT`, `sessionName` and `userName`. The fields `sessionPasscode` and `sessionIdleTimeoutMins` are optional. According to the Zoom plugin's ui-toolkit skill, the configuration also has settings for debug mode, the web endpoint and language. The skill's minimal example fills in the required fields like this:

```javascript
const config = {
  videoSDKJWT: "YOUR_JWT",
  sessionName: "test-session",
  userName: "User",
  featuresOptions: {
    video: { enable: true },
    audio: { enable: true }
  }
};
```